**Q: Does the "What If the Detective Built This" plugin come with a skill, and what's it for?**

Yes. Under "What's included," the plugin's Claude marketplace listing shows a skill named what-if-the-detective-built-this, which is the plugin's title in lowercase with hyphens. Its description begins: "Use to investigate suspicious results before approving a payment or acting on a claim." The timing is part of the purpose. The skill is meant for the point when results look suspicious and the payment has not yet been approved, or the claim has not yet been acted on.